OpenTelemetry destinations on Claude Platform remain available to organizations that use customer-managed encryption keys (CMEK), but their settings are encrypted with Anthropic's key. Those settings include the destination's name, its endpoint URLs, and its request headers. The header values are additionally write-only, which means API responses never return them.